**How does Anthropic know it's talking to my proxy, and do I hand over my keys?**

We're setting up an MCP tunnel in Claude Enterprise, and I assumed we'd upload our private keys to Anthropic. Is that right?

**Answer:** No. Both the private key of your certificate authority (CA) and the private key of your proxy's server certificate stay with your organization.

Anthropic identifies your proxy through certificates. In the TLS session, which is the encryption running from Anthropic through the tunnel to your proxy, Anthropic checks the proxy's server certificate against the tunnel's CA certificates. Only CA certificates that are neither revoked nor expired count in that check. If a tunnel has no CA certificate at all, Anthropic won't connect to it.